**Q: We changed a header on our telemetry destination. Will the compliance feed give me the before and after values, like a diff?**

Not for headers. In the Claude Compliance API feed (`GET /v1/compliance/activities`), a `platform_telemetry_destination_updated` activity records previous and current values for only four things: the endpoint URL, the traces URL, the content mode and the workspaces type.

Its `updated_fields` array names the configuration fields whose value changed, such as `"endpoint_url"`, `"headers"` or `"state"`, and it shows `"traces"` when any setting for traces changed. Header names and values are never included, so a header-only change looks like this, trimmed to the relevant fields:

```json
{
  "type": "platform_telemetry_destination_updated",
  "updated_fields": ["headers"],
  "updates": []
}
```

You learn that the headers changed, but not which header or what it contained.